A 3D-printing troubleshooting bot on Claude Fable 5.2 cuts old messages from long chats, and its developer plans to judge each repair by counting failed requests per day. That count overstates the damage. Under preserved thinking, each `thinking` block's `signature` records the `system` prompt, the `tools` and every earlier message. One edit invalidates all later blocks, and the same stale block fails again on every request that replays it.

The migration is measured per conversation instead. Before changing any code, the developer replays a test slice of conversations and writes down two numbers: the share of conversations with at least one prefix break (a point where the resent history no longer matches what a block recorded) and the turn at which each conversation first breaks. Both come from the same slice, and they form the baseline against which each fix is compared.